**Q: Our incident checklist for a compromised MCP tunnel says "detach upstream servers." Detach them from what, exactly?**

From the two places on Claude Platform that can reference them. The upstream MCP servers are the servers behind your MCP tunnel (a research preview feature), and detaching them has two parts.

First, remove those servers from any Managed Agent sessions that use them. Second, change your Messages API calls so that the servers' URLs are no longer passed in the `mcp_servers` block of the request. If you use both Managed Agents and the Messages API, do both.

This step comes second in the breach response, after you stop the tunnel stack and before you archive the tunnel.